**Granting just one connector tool in Claude Enterprise**

A team may need one tool from a connector and none of the others. A Claude Enterprise custom role can express that: the one tool gets "Always allow" or "Needs approval," and every other tool on the connector stays "Blocked." The grant can't exceed the level in the organization-wide tool policy. To build this arrangement, begin by setting the connector to "Custom" in the role.